The `update-user-attrs` command of the `claude-for-msft-365-install` plugin gives Claude specific instructions for its bulk CSV path, which sets Claude Office add-in attributes for many users. Claude writes the apply script (`apply.sh` or `apply.ps1`) next to the admin's `users.csv`, and the admin reviews and runs it. Claude is told not to `cat` either file, so the values never enter the chat. What it reports is the count of successes and the count of failures.